Once a study has closed, its records go into an archive under the sponsor's procedures, and sites receive notice when destruction is permitted. Six categories are kept: the final study report, safety reports, monitoring reports, case report forms (CRFs), source documents, and regulatory documents. That last category holds FDA correspondence, institutional review board approvals, versions of the informed consent form, and the protocol with its amendments. The retention list and archiving rule appear in Section 10.9, Data Handling and Record Keeping, of Anthropic's clinical-trial-protocol skill in anthropics/healthcare on GitHub.